A security lead at a mid-sized software company wants to try AI on her alert backlog but fears trusting it across everything at once. Anthropic's Zero Trust for AI agents guide offers a narrow starting point.

She picks one noisy detection rule whose false positive rate is already known to be high. A frontier model is wired into that rule's alert stream with read-only access to the underlying data, and it produces a structured disposition every time the rule fires. For two weeks, she measures how often the model agrees with a human reviewer. If the agreement rate is tolerable, she expands to the next rule. The guide is explicit that teams should not try to automate the whole queue at once, so her rollout grows one rule at a time.